Tomás, a senior engineer on a trading-systems team, assumes an AI model is useful only for drafting new functions, and he is skeptical it can help once code exists. Anthropic's guide "The AI investment firm" describes a wider role: engineers work with Claude at each stage of the software lifecycle. In the guide's account, Claude writes code together with unit tests and smoke tests. It also reviews changes and checks those changes for security issues. Applied to Tomás's next pull request, Claude could help write the feature and its tests, then review the change and look it over for security problems. The guide lists this lifecycle-wide use as one of the main back-office use cases at an investment firm.